Priya administers her company's Claude organization. She wants to see from her terminal which flagged messages Anthropic has sent to the company for a response. The List Review Cases endpoint, part of the beta Claude API reference, does this. A review case groups flagged messages, and the endpoint lists the cases of every organization that the API key can reach. She sends a GET request with a version header and a bearer token:

```bash
curl https://api.anthropic.com/v1/compliance/review/cases \
    -H 'anthropic-version: 2026-10-21' \
    -H "Authorization: Bearer $ANTHROPIC_API_KEY"
```

An Admin API key with the `read:compliance_review_cases` scope can call this endpoint, so that is the key she stores in `ANTHROPIC_API_KEY`. With no query parameters, the response holds both open and closed cases, newest first, 20 per page.